**Briefing: the Aura plugin on the Claude marketplace**

Aura is a plugin listed on the Claude marketplace at claude.com/marketplace/plugins/aura. Its listing sums it up in one line: "Company intelligence & workforce analytics". The first half of that phrase concerns information about companies, and the second half concerns measurements of the people those companies employ.

**What the listing says it does.** According to the listing, Aura lets users carry out five kinds of work:

1. Search company databases.
2. Analyze trends in employee headcount, which is the number of people a company employs.
3. Track hiring rates and attrition rates, attrition being the loss of employees over time.
4. Explore corporate structures.
5. Benchmark workforce metrics across industries, which means comparing those measures from one industry to another.

**Tools.** A tool is a named operation that a plugin makes available. The Aura listing names six of them:

- `find_companies`
- `get_company_subsidiaries`
- `get_monthly_headcount`
- `analyze_employee_growth`
- `breakdown_by_job_function`
- `analyze_seniority_levels`

Two of these names refer to companies themselves, `find_companies` and `get_company_subsidiaries`. The remaining four refer to aspects of a workforce: monthly headcount, employee growth, job function and seniority level. Two names begin with `get_`, two begin with `analyze_`, one begins with `find_` and one begins with `breakdown_`.